An engineer at a bicycle-sharing service is filling in an architecture wiki page for the link between Claude and the fleet dispatch tools. One field asks which key algorithm the generated signing authority uses, and a teammate has pencilled in a guess.

The link is an MCP tunnel in Claude Enterprise, on release 3.0.0. Its stack includes a setup component, which runs from the proxy image `tunnel-gateway` `v1.0.0`. When that component creates a certificate authority (CA), the entity that signs certificates, the CA uses ECDSA P-384.

The engineer can replace the guess with "ECDSA P-384" and note two conditions next to it. The algorithm is stated for release 3.0.0, and it describes a CA that the setup component itself creates.